**Briefing: scheduled runs of the morning pulse in Claude for Manufacturing**

**Scope.** In the Claude for Manufacturing plugin, `morning-plant-pulse` is the only skill that publishes the Operations dashboard, a Claude artifact with the fixed title `<Site>: Operations Command Center`. The dashboard holds `pulse_days` records, defined in `contracts/pulse-day-record.md`. A pulse run may be started by a schedule with nobody watching, and the plugin's `live-dashboard.md` addresses that case.

**Status of unattended publishing.** The file calls it unverified. Whether a session started by a schedule can publish and update artifacts has not been tested. Until it is, a scheduled pulse run checks for the tools as any other run does and falls back when they are absent. Skills are told never to claim that a scheduled run published anything, since only the run's own tool results say what happened.

**What falling back looks like.** When the publish tools are unavailable or a call fails, the run does not stall. It delivers the page in the conversation with its placement line and states in one plain sentence, with a short reason, that the dashboard was not updated. The file's example is:

> *The dashboard was not updated: the artifact tools are not available in this session. Here is today's page; save it over yesterday's.*

The other reasons it names are a refused publish and a failed record write.

**A design choice made for unattended runs.** Dashboard URLs are kept in the `## Dashboards` block on the Open work page, one line per dashboard. They are not placed in the `## Plant context` block, because changing that block takes two turns and an approval, which an unattended run cannot do. The URL points to the user's own page and is not plant configuration, so the skill writes the line without a gate.